**We only want Enterprise Frontier Safeguards for our own engineers using Claude. Do we still go through the "offer it to your customers" setup? Also, I think we've only accepted the ZDR terms so far.**

No. That setup, which is in beta, is for companies that serve Claude to their customers and want those customers' safety data in a bucket that the company or customer holds. To cover your own team's work, get Enterprise Frontier Safeguards (EFS) for your internal organization.

Your second point matters if you also serve customers. The zero data retention (ZDR) terms and the EFS terms are accepted separately. A company that accepted the ZDR terms but not the EFS terms follows the User profiles guide instead of the customer-facing EFS path.